Design systems built from a built-in starter theme in standalone Claude Design (claude.ai/design) are not moved to Claude. This holds even when someone has edited them. Empty design systems are left out of the move as well. The standalone version, where both kinds remain, closes on December 14, 2026.